A backend developer with ten years of experience notices that she now spends her days briefing an AI agent and hardly types code at all. She wonders whether others feel their job has shifted too. Sesh Nalla, VP of engineering at Datadog, described the same change in a July 21, 2026 claude.com article on Datadog's use of Claude Code.

"You're no longer writing the code; you're shaping the work," he said. In his account, the engineer decides what the agent should see, what tools it should have, what success means and how failure should be detected. Flow used to mean a direct relationship between intent and code. Nalla compared the new situation to everyone being "promoted three levels up into the management chain," which they didn't sign up for because they're engineers.